**Q: I'm starting in an immigration clinic. I heard the Illinois deadlines file in Anthropic's law clinic plugin includes the asylum filing rule even though that's federal. True?**

True. The Claude for Law School Clinics plugin always loads a federal table of typical deadline ranges alongside any state's, and the one in `legal-clinic/references/plausibility-bands/IL.md` has a row for the asylum one-year filing rule. It gives a typical range of about one year from the most recent entry and cites 8 USC § 1158(a)(2)(B). The note says that exceptions exist, without listing them. As with every range in that file, the figure is a plausibility window rather than a holding, and the citation counts as `[model knowledge — verify]` unless it has been replaced.